**Q: I'm assigning cleanup of unused MCP tunnels to someone on my team. What permission do they need in the Claude Console to archive one?**

They need the admin role in your organization. For MCP tunnels on Claude Platform (a research preview feature that routes traffic to MCP servers in your private network), the admin role covers creating and archiving tunnels, rotating the tunnel token, and managing certificates.

Someone with the developer role can view the **MCP tunnels** page and tunnel details, but can't change them. A developer could therefore review the list and note which tunnels look unused, and an admin would then do the archiving. Have the admin check each one first, because archiving is permanent and immediately stops the tunnel from accepting connections.